**Rubric hygiene**

Rubric hygiene covers three habits for the grading criteria of a Claude app eval. A specific complaint is rewritten as its principle, so "it shouldn't cite Wikipedia" becomes "cites credible sources" with no domain hard-coded. Criteria are compared to confirm that no two score the same underlying quality. Any checkable claim, such as "the API returns field X", is verified against docs or code before it is baked in, because rubrics are as prone to hallucination as other generated text.